**Newbie question: does "idle" on a Managed Agents workflow run mean it finished its work and has nothing left to do?**

It means paused, not finished. In Claude Managed Agents (beta), `workflow_run.status_idle` says that a dynamic workflow run (a job the agent starts for work with many pieces) was paused, and `idle` is simply the name of that state. Reaching the session budget, the session's spending cap, is one example of a cause. A finished run sends `workflow_run.status_ended` instead.

The idle event has two limits. Its payload is the `workflow_run_id`, and it doesn't say why the run paused. Also, a pause after an interrupt might not send the event, so the absence of `workflow_run.status_idle` doesn't prove that a run is still executing.